`claude-opus-5-5` can't stay as a named fallback model when a project migrates from Claude Opus 5.6 to Claude Fable 5.2. A fallback model is the one that re-runs a request the primary model declined, and Claude Fable 5.2 has its own set of permitted fallback targets. Replace the Claude Opus 5.5 entry with one of those targets as part of planning the migration.